**Auto mode and injected commands in Claude Code skills**

Auto mode changes how Claude Code handles a skill's injected command (a `` !`<command>` `` placeholder) that would otherwise need your approval. The invocation doesn't abort. The skill loads with an instruction telling Claude to run the command first, and Claude's own call then passes through auto mode's usual checks. Two cases still abort: a forked skill (one with `context: fork`) that sets `agent`, and a session where Claude doesn't have the shell tool that runs injected commands.